**Numbers for the Friday review**

A catering company's developer keeps a hand-made log of every Claude API call from the menu-planning tool, so he can report on it each week. His manager then also asks how the sales staff are using claude.ai, which his log never sees.

Built-in pages answer both questions, and the right one depends on the kind of organization. For the Claude Console organization behind the menu tool, the Usage page at `https://platform.claude.com/spending/api-usage` and the Cost page at `https://platform.claude.com/spending/cost` show what the organization uses and spends. For the Claude Enterprise organization that the sales staff belong to, the Analytics dashboard in claude.ai at `https://claude.ai/analytics` shows how people use Claude.

He opens the two Claude Console pages for the menu tool and the Analytics dashboard for the staff question.